Standalone Claude Design and Anthropic's built-in Design artifact type are reported separately in the Compliance API's effective organization settings (`GET /v1/compliance/organizations/{organization_id}/settings`): the former by `claude_design_enabled`, the latter by `artifact_type_design_enabled`. Every other built-in type has its own flag for whether members can create it. Data artifacts, such as dashboards, map to `artifact_type_dashboards_enabled`. Docs, Motion, Sheets, Slides and Whiteboard map to `artifact_type_docs_enabled`, `artifact_type_motion_enabled`, `artifact_type_sheets_enabled`, `artifact_type_slides_enabled` and `artifact_type_whiteboard_enabled`.